**Anything to do on the Azure side before I go live with `supplier: azure`? First time connecting self-hosted Claude Managed Agents to our gateway.**

Two things. The Microsoft Entra ID token is issued to the server's own Azure identity, which you set up the same way as for Entra ID under Microsoft Foundry.

1. If the gateway's app registration requires an app role, assign the role to that identity before you start the server. An assignment made afterward takes effect only when the server gets another token.
2. Run a turn through the gateway under the identity that your servers will use. Do this before you rely on the `azure` credential supplier, and don't substitute a different identity for the test.